The `anthropic-version` header, which states the Claude API version of a request, is visible to interceptors in the Claude Java SDK release for API version `2026-10-21`. The client attaches the default header first, and interceptors run afterward. Version 2 of the Java SDK used the opposite order: interceptors ran, and then the backend added the default `anthropic-version` header.